A site reliability engineer named Tomás keeps an Admin API key for his organization's housekeeping scripts. He writes a new script that should report which outside token issuers are configured, plugs in the same key out of habit, and cannot get the call to work.

His credential is the wrong kind. The Claude API's List Federation Issuers endpoint, `GET /v1/organizations/federation_issuers`, does not accept Admin API keys. It requires an OAuth access token that carries the `org:admin` scope, sent as a bearer token in the `Authorization` header.

Tomás can get such a token by running `ant auth login --scope org:admin`, or through a workload identity federation rule. With that token in place of the Admin API key, the request meets the endpoint's authentication requirement.